A construction firm's developer already has a working importer for the Claude Console organization behind its site-inspection app. Now the estimators have moved onto Claude Enterprise, finance wants each building job billed for its share, and he has budgeted two weeks for a second importer.

He can reuse the first. The Usage and Cost Analytics API (in beta) serves Claude Console and Claude Enterprise organizations with the same endpoints, parameters and response fields. The credential is what changes: a Console Admin API key or another Admin API credential for the Console organization, and a key with the `read:analytics` scope for the Enterprise organization.

The billing request fits the Enterprise side. In a Claude Enterprise organization, cost and token usage can be broken down by claude.ai project and project tag for chargeback. Some dimensions, such as `api_key_id`, apply only to Claude Console organizations.